**Q: What has to be true before we can merge another org under our Claude parent organization?**

A merge brings an invited organization under your parent organization, the entity that stores shared single sign-on (SSO) settings. Four requirements apply:

- The Team or Enterprise organization that sends the proposal must have verified domains in its parent organization.
- Every member of the invited organization must have an email address that matches those verified domains.
- The invited organization must approve the merge, through an Admin if it is a Claude Console organization or an Owner if it is a Claude organization.
- The invited organization can't already belong to a different parent organization.